**Comparison: citation fixes and translation requirements in the toml 0.10.2 audit**

The code migration kit in Anthropic's repository anthropics/code-migration-kit-with-claude-code includes audit notes from its run migrating the Python library toml 0.10.2 to TypeScript. In skeptic round 1, the audit reviewed the inventory rows. Four of its findings are set side by side here: two concerned a row's citations or labels, and two stated what the TypeScript translation needs.

| Location | Finding | Kind |
|---|---|---|
| 3 decoder rows | Line citations were off by one: 35 became 36, and 148 became 149 twice. One recursive `load` call was mislabeled as a forward to `loads`. | Citation and label |
| encoder.py:302 | The row cited a nonexistent rulebook row, though its substantive claim that the rulebook was silent was true. | Citation |
| encoder.py:260 | The variable `t` needs an explicit declared type, shown below. | Translation requirement |
| encoder.py:203 | The recursive `dump_sections` call passes raw list elements, so the site needs a cast and a `TODO(port)` marker. | Translation requirement |

For encoder.py:260, the type that `t` must be declared with is:

```ts
Array<string|number|(string|number)[]>
```

Without that declaration, the dead branch narrows to `never` under strict `tsc`. Here `tsc` is the TypeScript compiler, and `never` is the TypeScript type that has no possible values. `TODO(port)` is a marker left in the translated code at the affected site.

The decoder and encoder.py:302 entries dealt with what a row pointed to or how it was labeled. The encoder.py:260 and encoder.py:203 entries told the translation what to write.